**Q: I've run a GoHighLevel pipeline for years. My understanding is that if I tell the Sales Pipeline for GoHighLevel plugin to close a deal, it writes the change right away with no confirmation. True?**

That is mistaken. Changes to deals go through the `update-deals` skill, and its description says each one is made after approval. The plugin's listing in the Claude plugin marketplace likewise says that deals are moved, updated or closed "after you approve the exact change." The skill can move a GoHighLevel deal to another stage, change its value, owner or close date, mark it won or lost, or add a new deal. The approval condition applies to every one of those actions.